**Q: Setting up a separate account in every tool just for the Claude Tag agent seems like busywork. What do I actually get from it?**

You get two practical benefits. The first is auditability: when the Claude Tag agent has its own account in a service, its activity is separately auditable in that tool's logs, distinct from what people or other bots did.

The second is clean revocation. You can revoke the agent's access to a tool without touching anyone else's access. With a key that other people or automations share, that separation is missing. This is why each connector, the credential Claude uses to act in a tool from Slack channels, should point to an identity created specifically for the agent.